**I assume the IRAC grader in the claude-for-legal student plugin hands back a corrected version of my essay. Does it?**

No, it never rewrites the essay. The `/law-student:irac-practice` skill in Anthropic's Law Student Plugin grades the IRAC essay you wrote, looking at four things: structure, issues, rules, and analysis. It also tracks patterns across sessions, so its view of your work extends past a single essay. The skill is one of several in the plugin deliberately built not to give you the answer or write the thing for you. Any revision after grading is your own work.